A beekeeping-supplies store has a question-answering widget that still calls an older Claude Opus model on Amazon Bedrock. Its maintainer has been putting off the upgrade, picturing an evening of opening files one after another to find everything that depends on the old model.

Claude Code can take on that migration. From a Claude Code session in the project, enter:

```text
/claude-api migrate this project to the latest Claude Opus model
```

This asks Claude Code to move the project's code to a newer Claude model. When working with Claude in Amazon Bedrock, use the latest Claude Code version, which `claude update` installs. Afterwards, confirm that model IDs for the `bedrock-mantle` endpoint carry the `anthropic.` prefix, as in `anthropic.claude-opus-5-5` for Claude Opus 5.5. That model isn't marked Open, so check its access criteria in the AWS console.